The file `.claude/commands/commit.md` in the GitHub repository anthropics/claude-agent-sdk-python defines a custom slash command for Claude Code. Its frontmatter, the block of settings between `---` lines at the top of the file, gives the command this description:

```
description: Create a git commit
```

The repository that holds it is the Claude Agent SDK for Python, which is installed with `pip install claude-agent-sdk`.